A team running a SQL-writing assistant on the Claude API lowers a setting and sees average task time drop by about a second. One engineer calls it an improvement and another calls it luck. Neither has a way to settle it.

They need to know the noise, meaning how much the timing moves when nothing has changed. To estimate it, they run the current setup twice on the eval, the project's quality test set. The gap between those two runs is the noise.

Suppose the two unchanged runs differ by two seconds. Their one-second gain sits inside that gap, so the honest finding is "can't tell". That is a different statement from "no change": the setting may help, but this measurement cannot show it either way. "Can't tell" is a legitimate result in Claude API latency work, and the team reports it as such.